# Decision guide: `/v1/tunnels` or `/v1/organizations/tunnels`?

Two sets of Claude API endpoints currently deal with tunnels. The older set belongs to the Admin API and lives at `/v1/organizations/tunnels`. The newer one is the Tunnels API, whose List Tunnels endpoint is `GET /v1/tunnels`. The Tunnels API supersedes the Admin API endpoints, and those older endpoints stay available during a migration window.

**You are writing new code that lists tunnels.** Call `GET /v1/tunnels`. It belongs to the replacement API, so building on it avoids starting out on endpoints that have been superseded.

**You have existing code on `/v1/organizations/tunnels`.** Those endpoints remain available while the migration window is open, which gives you room to plan the move to the Tunnels API instead of switching at once.

**You need an interface that holds still.** Weigh the status of the Tunnels API first. It is in research preview, and changes can arrive with no deprecation period. Keeping the tunnel calls in one small module limits how much code such a change touches.

**You have decided to use the Tunnels API.** Set up the request headers for List Tunnels as follows:

| Header | Notes |
|---|---|
| `anthropic-beta` | Must include `mcp-tunnels-2026-06-22`; the Tunnels API requires it |
| `anthropic-version` | Optional string, for example `2026-10-21` |
| `anthropic-workspace-id` | Optional string |